A product designer at a logistics company has a written description of a shipment-tracking flow and a component library, and he wants working screens out of the two. A colleague mentioned a ready-made command, but his company's admin controls add-ons and he can't find it.

The command is `/design-handoff`, a skill that ships with the Design plugin for Claude Cowork. It generates developer handoff specs from a design, and it is already structured to read a flow description and a component library and emit a wired, clickable HTML build. The plugin is optional. If an admin manages plugins and the Design plugin isn't available yet, he can skip it and ask Cowork in a plain prompt to build a clickable HTML prototype of the flow using only components from the design system library. That prompt works without the plugin.